The RBAC Groups API is a part of the Claude API that is offered to Claude Enterprise organizations only. The restriction applies to the API as a whole, so it also covers individual endpoints such as List RBAC Group Members (`GET /v1/organizations/rbac_groups/{rbac_group_id}/members`), which lists the members of an RBAC Group. Organizations of any other kind are outside its availability.